**My MCP tool returns a link to a status resource that clients subscribe to. Did the tasks proposal forbid that, and what's wrong with it?**

It didn't forbid it. SEP-1686, the Model Context Protocol proposal created 2025-10-20, called resource-based tracking technically feasible and left servers free to use it. The objection was that it's a convention, much like splitting a tool into `start_tool` and `get_tool`, so different servers would implement it differently.

Clients have no consistent way to separate ordinary resources, meant to be exposed to models, from status-tracking resources, meant to be polled by the application. They also lack a standard way to correlate a returned resource with the tool call that produced it. Tasks were proposed as the standardized alternative. The SEP is now a historical record.